**Q: Auth for our Zoom WebSocket service works most of the day and then fails at random. A colleague suspects the server clock or an old cached token. Is that plausible?**

Yes, those are the two suspects named for exactly this symptom. The WebSockets preflight runbook in the Zoom plugin for Claude (partner-built, in anthropics/knowledge-work-plugins) says that if auth fails intermittently, you should check for clock skew, meaning a system clock that has drifted from the correct time, and for stale cached tokens.

Its token sanity checks include two more items. Verify that the token response is JSON and contains `access_token`. Record the token's expiry and refresh proactively instead of waiting for it to lapse.